The sandbox network that Farah inherited at her nonprofit has one private subnet and no way out to the internet. She hoped to reuse it for the service that will carry her small team's Claude Code requests.

That network falls short of what the AWS example deployment of Claude apps gateway requires, in two ways. The VPC must have at least two private subnets in different Availability Zones (AZs), because the internal load balancer in front of the gateway needs subnets in two AZs. The VPC must also have outbound internet access through a NAT gateway, because Claude apps gateway needs egress to Amazon Bedrock and to her identity provider.

Farah has to add a second private subnet in another AZ and provide the NAT gateway before she starts the walkthrough.